**The `FederationRule` object**

`FederationRule` is the Claude API object that represents a federation rule: an authorization rule binding an external OIDC (OpenID Connect) identity to Anthropic. The rule performs two steps. It evaluates its match conditions, and it mints an OAuth access token for the resolved target. On the object, the conditions appear under `match` and the target under `target`. The Archive Federation Rule endpoint returns a `FederationRule` object as its response.